An empty `thinking_delta`, one whose `thinking` field is `""`, is a normal part of a Claude Messages API stream. When the thinking display setting (which decides the text of thinking deltas) is `"omitted"` or the beta `"updates"`, a thinking block that holds reasoning sends at least one such delta and then its signature. Empty deltas can also open a thinking block that goes on to have text.